Nowhere in a bookkeeping app's code is thinking depth ever set, yet its admin screen is supposed to show which level each Claude model runs at. The developer was about to print "medium" in every row.

The setting in question is the `effort` parameter, which steers how much a model thinks under adaptive thinking. When a Claude API request leaves it out, a per-model default applies:

| Model | Default effort |
| :-- | :-- |
| Claude Haiku 5.5 | `medium` |
| Claude Sonnet 5.6 | `medium` |
| Claude Opus 5.6 | `medium` |
| Claude Fable 5.2 | `high` |

The Claude Fable 5.2 row must read `high`. These are the defaults on the Claude API. A model listed with no default effort value doesn't support the parameter at all, so its row should say "not supported" and the app shouldn't send `effort` to it.